Moving to Claude Team from Claude Max or Claude Ultra means the monthly Claude API credits must be claimed again. The upgrade ends the link that connected a Claude Console organization to the Max or Ultra plan. A Team owner can claim the team's credits once the Team plan has been active for 7 days. The plan roles allowed to claim are Primary Owner and Owner, and the person also needs the Admin or Billing role in the Console organization.